**Why groundwork comes first in regulated science**

Anthropic's Life sciences AI adoption index, a page on claude.com, makes the case that adopting AI in life sciences carries particular difficulties. Three of them stand out in its account.

The first is the cost of a mistake. Anthropic writes that AI errors in this field "have real consequences," and it gives three examples: a finding that is misplaced in a regulatory submission, a protocol that is flawed, and a citation that fails to hold up under review. The second difficulty concerns data, which Anthropic describes as fragmented across discovery, development and manufacturing. The third is compliance. In Anthropic's view, frameworks like GxP, 21 CFR Part 11 and the EU AI Act set a bar that most general-purpose AI deployments weren't designed to clear.

For organizations working under these conditions, the index page provides an AI Adoption Assessment together with a guide for download that goes step by step through building, piloting and scaling AI in regulated science. That guide, The Enterprise AI Transformation Guide for Life Sciences, opens with a part called "Lay the foundation." Some of its subjects are organizational: how to secure executive sponsorship, how to build coalitions across functions, and how to address scientific skepticism directly. The part also includes governance frameworks, which compliance and quality teams can sign off on before the first user logs in.